**Reference: the 12 tools of the Port IO plugin**

The Claude marketplace lists Port IO as a plugin that links Claude directly to Port's context lake and software catalog, under the tagline "Search your context lake and safely run actions." It comes with 12 tools, which can be sorted into two groups by their names.

*Eight paired tools.* Four Port object types each have a tool whose name begins with `list_` and a counterpart whose name begins with `upsert_`. In general software usage, "upsert" means creating a record or updating it if it already exists.

| Object type | List tool | Upsert tool |
|---|---|---|
| Blueprints | `list_blueprints` | `upsert_blueprint` |
| Entities | `list_entities` | `upsert_entity` |
| Scorecards | `list_scorecards` | `upsert_scorecard` |
| Actions | `list_actions` | `upsert_action` |

The list tools use plural nouns and the upsert tools use singular ones, so the pair for entities is `list_entities` and `upsert_entity`.

*Four unpaired tools.* The rest have no list-and-upsert partner:

- `run_action`
- `search_port_knowledge_sources`
- `load_skill`
- `list_integrations`

Counting by prefix gives a second view of the same set. Five names start with `list_`, four start with `upsert_`, and one each starts with `run_`, `search_` and `load_`. Integrations are the one thing that has a list tool and no upsert tool. Actions appear in three tool names, more than any other object type, because `run_action` sits alongside `list_actions` and `upsert_action`. The plugin's page is claude.com/marketplace/plugins/port-io.